**What ends a fixed-team run, and what happens to the helpers**

When the lead agent finishes, the run finishes: helpers in the Claude Cookbook's fixed N-agent team pattern do not get to decide the end, and any that are still waiting for replies are stopped. In this Python recipe, built on the Anthropic SDK and `asyncio`, the helpers are background tasks held in the list `helper_tasks`. Shutdown takes two steps, `for t in helper_tasks: t.cancel()` and then `await asyncio.gather(*helper_tasks, return_exceptions=True)`. Both sit in the `finally` clause of `run_team`, attached to the `try` that awaits the lead's agent loop.